A finance course wants to give students a worked discounted cash flow (DCF) model for Costco, and the instructor has a checklist that the spreadsheet must pass. The course's Python developer needs the smallest working pattern.

An outcome in Claude Managed Agents (beta) fits, because the job is one deliverable with gradeable criteria. The code creates a session, then sends a `user.define_outcome` event:

```python
session = client.beta.sessions.create(
    agent=AGENT_ID,
    environment_id=ENVIRONMENT_ID,
    async_tools={"type": "enabled"},
    title="Financial analysis on Costco",
)

client.beta.sessions.events.send(
    session_id=session.id,
    events=[
        {
            "type": "user.define_outcome",
            "description": "Build a DCF model for Costco in .xlsx",
            "rubric": {"type": "text", "content": RUBRIC_MD},
            "max_iterations": 5,
        }
    ],
)
```

`RUBRIC_MD` holds the instructor's checklist as Markdown. Work begins when the event arrives, so no `user.message` follows. `max_iterations` is optional, with a default of 3 and a maximum of 20.